An internal tools developer builds a form that lets managers narrow a daily artifact report. He added a free-text box for the field name, and when a manager typed `department`, the request came back with a 400 error.

The report uses Get Artifact Activity, the beta Claude API endpoint `GET /v1/organizations/analytics/artifacts`. Its `filter[]` parameter takes `dimension:value` pairs and supports exactly five dimensions: `artifact_type`, `is_shared`, `product`, `rbac_group_id` and `user_id`. Any unsupported dimension returns 400, which explains the failure. He should replace the text box with a dropdown of those five names. If the manager's department corresponds to an RBAC (role-based access control) group, `rbac_group_id` is the dimension to use, written as `filter[]=rbac_group_id:{id}` with the group's id in place of `{id}`.